**`SANDBOX_ENV`: an allowlist for `docker run -e`**

`SANDBOX_ENV` is the tuple of variable names that a Python launcher forwards into a per-session sandbox for self-hosted Claude Managed Agents (beta). The `docker` process receives the merged `env`, but only the listed names reach the container, and `ANTHROPIC_BASE_URL` goes in only when the host sets it.

```python
SANDBOX_ENV = (
    "ANTHROPIC_ENVIRONMENT_ID",
    "ANTHROPIC_WORK_ID",
    "ANTHROPIC_SESSION_ID",
    "ANTHROPIC_WORK_SECRET",
    "ANTHROPIC_BASE_URL",
)
env = os.environ | {
    "ANTHROPIC_WORK_ID": work.id,
    "ANTHROPIC_SESSION_ID": work.data.id,
    "ANTHROPIC_WORK_SECRET": work.secret or "",
}
forward = [arg for name in SANDBOX_ENV for arg in ("-e", name)]
launcher = await asyncio.create_subprocess_exec(
    "docker", "run", "--rm", "--detach", *forward, "your-image", env=env
)
```

If you swap Docker for another launcher, it too must never forward the environment key or your API key.